`https://api.anthropic.com` appears as the address in cURL samples, and it must be swapped out when your client targets a self-hosted Claude Managed Agents server. Replace it with `$ANTHROPIC_BASE_URL`. If you leave the original address in place, the request goes to Anthropic rather than your server, and your credential goes along with it. Make this edit before running any sample, such as one that archives or deletes a session.